**Two Bedrock accounts, one from July 2026 and one from September 2026**

A company calls Claude Opus 5.5 from two Bedrock accounts and leaves `prefix_mismatch_behavior` unset in both. The one whose first Claude use came in September 2026 falls after the August 31, 2026 cutoff (the day itself counts), so a 400 is possible when it resends thinking blocks over edited history. For the July account the error is neither promised nor excluded. Vertex projects follow the same date. Both accounts need identical remediation, and neither can treat its age as protection from the history-editing 400, "The block is bound to a different conversation."